**Questions and answers on the riv2025-long-horizon-coding-agent-demo**

This archived Anthropic repository, built for AWS re:Invent 2025, holds an autonomous agent that turns GitHub issues into full-stack applications. The answers reflect its `CLAUDE.md` as of 2026-02-26.

*Which model, region and role were configured?*
The model was `us.anthropic.claude-opus-4-6-v1`, the region was `us-east-1`, and the execution role was `claude-code-agentcore-role`.

*Where did the code live?*
The working branch `kb/improved-harness` held the harness code. The app that the agent generated was on `agent-runtime`.

*What starts the agent?*
You open an issue with `gh issue create` and give it a rocket reaction. A poller picks such issues up on a 5-minute cycle, and running the "Agent Builder" workflow by hand triggers the agent at once.

```bash
gh api repos/KBB99/riv2025-long-horizon-coding-agent-demo/issues/ISSUE_NUM/reactions -f content=rocket
gh workflow run "Agent Builder" --repo KBB99/riv2025-long-horizon-coding-agent-demo -f issue_number=ISSUE_NUM
```

*How is progress observed?*
There are four views. `gh run list` with `--workflow "Agent Builder"` shows workflow runs, the issue's comments can be read, and `gh api` lists commits on `agent-runtime`. For live output, `aws logs filter-log-events` reads the CloudWatch log group `/aws/bedrock-agentcore/runtimes/<runtime ID>`, where OTEL (OpenTelemetry) makes the agent's subprocess output visible in events containing `agent.entrypoint`.

*In what order did the agent build?*
After the phase-ordering fix for issue #17 (commit `8dfdae7`), the order was shared → infra → backend → frontend. Earlier it had built the frontend only. The fix swapped the grading language in the prompts for phase-completion incentives.